**The `resource` and `scope` checks**

The `resource` and `scope` parameters accompany each workload authorization grant, the signed JWT that a self-hosted Claude Managed Agents deployment exchanges for an access token. For `resource`, the authorization server confirms that the agent can use the MCP server it names. For `scope`, the server confirms that the agent can have what is requested. When `scope` is absent, the check applies to the server's default scope.